**A colleague told me Access Transparency always needs a request to our account rep. We have Enterprise Data Controls. Is that true for us?**

Your colleague's rule has an exception, and you fall under it. Organizations with Enterprise Data Controls or Enterprise Frontier Safeguards don't need to request Access Transparency, the record of human access to your data by Anthropic personnel.

On Claude Platform, Claude Platform on AWS and Claude Models on Google Cloud (Anthropic managed), it turns on automatically for a workspace once you take certain steps in that workspace. This activation is per workspace, and a workspace where Access Transparency isn't on gets no records. Enabling it for a whole organization is the route that goes through your Anthropic account representative and an eligibility review.